P3 (Medium) is the third of four priority levels defined by the ticket-triage skill in Anthropic's customer-support plugin. It describes a feature that is partially broken but has a workaround, with only a single user or small team affected. The issue is inconvenient without blocking critical work, and the customer is not escalating urgently. The skill's SLA (service-level agreement) expectation for P3 is a response within 1 business day and a resolution or update within 3 business days.